**Q: I switched models in Claude Code and TodoWrite is gone. Did they remove the to-do tools entirely?**

No, they became model-dependent. Claude Code 2.1.268 (September 10, 2026) changed the task-tracking tools, meaning TaskCreate, TaskGet, TaskUpdate, TaskList and TodoWrite, to be offered only on Claude 3.x, Opus 4.0–4.7, Sonnet 4.0–4.6 and Haiku 4.5. On any model outside that list, you can enable them by setting an environment variable before you start Claude Code:

```
CLAUDE_CODE_ENABLE_TODO_TOOLS=1 claude
```

If your new model isn't one of those listed, that explains the missing tool, and `CLAUDE_CODE_ENABLE_TODO_TOOLS=1` brings it back.